Flagging sign-up bonuses over $1000 in general while blocking them in New Jersey takes two rules, although a policy team can say it in one sentence. In the Claude Cookbook's content moderation pipeline ("Content policy enforcement with Claude"), that synthetic example compiled to `custom_signup_bonus_over_1000_review` with action `flag` and `custom_signup_bonus_over_1000_nj_block` with action `block`. Merging the two or losing either half is forbidden by the instructions Claude receives in the prompt of `compile_single_rule`, the function that compiles one plain-English sentence into rules.